**Which Claude Code wrapper variable do I need?**

*IT admin here. There seem to be two ways to wrap things in Claude Code, and I don't know which to deploy.*

Decide by what has to be wrapped.

If your mandatory corporate launcher must start Claude Code's own processes, such as the background service, agent view sessions and post-update relaunches, use `CLAUDE_CODE_PROCESS_WRAPPER`. It requires Claude Code v2.1.208 or later, the matching `processWrapper` setting requires v2.1.210 or later, and Windows ignores the variable.

If the goal is to wrap shell commands Claude runs for the user, including Bash tool calls, hooks and the commands that start stdio MCP servers, use `CLAUDE_CODE_SHELL_PREFIX`.

The scripts aren't interchangeable: the process wrapper gets separate argv tokens to `exec`, while the shell prefix gets one shell-quoted string in `$1` to re-evaluate.